**Where a Claude Tag AWS connection gets its name**

When an admin registers an IAM role with Claude Tag, the role's own name is used as the name of the connection. Typing `arn:aws:iam::123456789012:role/ClaudeTag` therefore produces a connection called ClaudeTag. That value goes in the **Role ARN** field of the dialog you reach from **Federated agent access**, then **Cloud roles**, then **Connect an AWS role**. The person doing this has to be an organization Owner or hold full Claude Tag management permission as an admin, and the role must live in the standard AWS partition.